**Exclusions from Legacy ZDR, grouped by whether an exception exists**

Legacy zero data retention (Legacy ZDR) is Anthropic's arrangement for not storing prompts or responses at rest after an API response is returned, except where needed to comply with law or combat misuse. Its exclusions are easier to remember when sorted by one test: does the rule come with a stated exception?

*Three rules do.*

- Claude Managed Agents is stateful, and its session transcripts remain until you delete them. Self-hosted Claude Managed Agents is the exception, because there you store the transcripts yourself.
- Covered Models require 30-day data retention. The exception is an organization that qualifies to use them with zero data retention (ZDR), and the Legacy ZDR rule is given model by model.
- The Claude Teams and Claude Enterprise product interfaces are not ZDR-eligible. Claude Code on Claude Enterprise is the one exception, yet it does not join Legacy ZDR. It has a distinct ZDR offering, restricted to qualified Claude Enterprise accounts and enabled separately by Anthropic. The Claude Code ZDR documentation at https://code.claude.com/docs/en/zero-data-retention applies to Claude Enterprise organizations only.

*Two rules, for contrast, come with none.*

- Claude for Excel is not currently ZDR-eligible.
- Flagged content and legal holds are not covered by Legacy ZDR. They are subject to retention that applies regardless of the arrangement an organization has.

Each exception has a different trigger: self-hosting for Managed Agents, the organization's qualification for Covered Models, and a qualified Claude Enterprise account plus separate enablement for Claude Code.